The analysis tool, which let Claude write and run JavaScript in Claude.ai, launched on October 24, 2024 as a feature preview that users enabled themselves. Anthropic's instructions at the time said to log into Claude.ai to turn the preview on. All feature previews were managed from one place, reached by clicking on your name in the bottom left corner.